# Decision guide: which Compliance API record answers the question?

The Claude Compliance API activity feed (`GET /v1/compliance/activities`) answers some questions with a dedicated activity type. It answers others with an entry nested in the `updates` array of a `claude_user_settings_updated` activity, which covers a user's personal settings.

**Was evidence sent in for the organization's verification?** Look for the activity type `verification_evidence_submitted`. Its `verification_id` is the tagged ID of the verification, `verification_type` gives the type of verification the evidence was for, and `actor` is included as well.

**Which account was connected in the Verification Portal?** The activity type `verification_portal_account_linked` records that an account was linked to the organization there. The string field `account_id` identifies it as an AWS account ID, a Google Cloud project number or a user profile ID such as "uprof_01HX...".

**Did a user's Claude Code Workflows setting change?** Open the settings activity and find a `ClaudeCodeWorkflowsEnabled` object, which concerns the Workflows setting for cloud sessions.

**Did a user change their memory setting?** The `EnabledSaffron` object in `updates` covers the user's own memory setting in the named organization, and it is recorded when saved for one organization. It cannot confirm that memory is active, since organization settings can keep memory off. A null or missing value leaves the decision to the default.

**Did a user change whether Claude can search their earlier chats?** Check for `past_chat_search_enabled`, the setting that lets Claude search and reference past chats, also recorded when saved for one organization. With no on or off stored for that organization, the value is null or missing and a default applies. The feature may be unavailable there in any case.